**Q: How do I find legal skills that other people have written for Claude for Legal, and is anything checked before they're installed?**

Use the `legal-builder-hub` plugin, which provides community skill discovery and install with a trust gate. Skill Registry Browser (`/legal-builder-hub:registry-browser`) searches watched registries for community legal skills. Once you pick one, Skill Installer (`/legal-builder-hub:skill-installer`) installs it with trust checks and skills-QA. That quality check also has its own agent, Skill QA (`/legal-builder-hub:skills-qa`), which evaluates a skill against the Legal Skill Design Framework. In Anthropic's Claude for Legal, a skill lives in a plugin's `skills/` folder and is invoked as a `/<plugin>:<skill>` slash command.